Midway through a refactor, a game developer at a studio finds that Claude Code refuses her prompts and slash commands, and a plugin she installed herself can hardly read anything.

This matches a stop: the engine is reporting that a mod her organization requires has stopped running. While that report lasts, the built-in copy of the sec-default mod refuses prompts, commands, model requests, tool calls and agents, no matter who starts them. It also refuses nearly all calls that a person's plugin makes on `$`, the object hooks make their calls on, and that includes reads. The studio's other plugins keep the rest of their calls, so one of their hooks that needs no tool or model goes on judging. Whatever tells her about the stop continues past the user tier, the tier where her own plugins sit.